**How long Anthropic keeps Claude Code data for Team, Enterprise, and API users**

Commercial customers of Claude Code, whether on Team, Enterprise, or the API, have a 30-day retention period as standard. Buying the standard Enterprise plan does not change that figure. An organization using Claude Code on Claude for Enterprise that needs a different arrangement works with its account team, which checks eligibility and then turns the option on for that one organization. The option, open to qualified accounts only, is zero data retention, abbreviated ZDR.